A pull request at a telecom field-service software company adds a weekly job: fetch Anthropic's latest roster of qualifying companies and switch off any current client that has dropped from it.

Half of that job is right. A platform that offers Enterprise Frontier Safeguards (EFS) should check for a new version of the eligibility list. The newest version, however, is for customers the platform hasn't yet given the eligibility mark. A carrier that was eligible on the day the company first served it with EFS keeps its eligibility after coming off the list. The exception is when Anthropic tells the company otherwise. So the job should apply the fresh list to unmarked prospects and leave existing EFS clients alone. Approval is tracked separately, by reading `programs.efs` on each customer's user profile on a schedule.